Bea likes a tidy workspace. Her conference deck now lives in Claude, and the locked leftover on the old design site bothers her, so she wants it gone.

As the project's owner, she can delete its read-only copy in standalone Claude Design, and the artifact in Claude isn't affected. The deletion takes more than the copy, though. Everyone's chats and comments in it are deleted too, along with any files that didn't move. It can't be undone, and she can't move the project to Claude again later.

Before deleting, Bea downloads the copy's .zip, which includes files that didn't move. Downloads leave out chats and comments, so she saves what she needs from those separately and asks her co-presenters to do the same.